**Worked example: an NCR with two unknowns**

Consider a hypothetical plant that uses the `ncr-writeup` skill from Anthropic's Claude for Manufacturing plugin. An inspector raises a nonconformance report (NCR), containment finds that suspect parts reached a customer, and two things are missing: the plant has no quality document library, and nobody at hand knows the customer's contractual notification window.

**The missing history.** The skill tells Claude to state "no searchable history available" and to use the value `no_searchable_history`, not `first_occurrence`. Staying silent is ruled out. Under the plugin's shared `absent-is-not-zero.md` file, silence would be read as "no recurrence," which claims far more than the evidence supports and is exactly the wrong thing to tell a quality manager.

**The missing window.** Normally Claude adds the contractual window to `found_at`, records the result as `notification_deadline` (a timestamp with its time zone) and places it at the top of the customer notification draft. Here it is told to say that the window is unknown and to ask where the customer's terms are recorded. The skill's reason is that "an invented 48 hours that is really 24 is worse than an open question."

**The draft.** The skill lists these contents:
- part, revision, quantity shipped and the shipments involved
- the nonconformance in plain terms, against the cited requirement
- the request to the customer, usually to quarantine the receipt and confirm whether any have been installed or shipped on
- the plant's actions and when the customer will hear next
- the NCR reference

**The handoff.** The notification remains a draft until a quality owner approves it, under the plugin's Chain 2 and Chain 5 approval gate. The skill describes it as the most consequential thing the plugin will ever put in front of a person.